**Our gateway fronts Claude on Google Cloud using `rawPredict`. I expect the Managed Agents server needs Google credentials as well as the gateway key, right?**

No. With `format: vertex-raw-predict`, a self-hosted Claude Managed Agents server gets no Google credential. It sends only your gateway's own credential, configured in the `inference.credentials` block.

Set `inference.gateway.url` to the gateway's `rawPredict` route, which must end in `/{model}:rawPredict`:

```yaml
inference:
  provider: gateway
  gateway:
    url: "https://llm-gateway.example.com/v1/projects/my-project/locations/global/publishers/anthropic/models/{model}:rawPredict"
    format: vertex-raw-predict
    model_map:
      claude-opus-5-6: "claude-opus-5-6"
      claude-sonnet-5: "claude-sonnet-5"
```

Values in `model_map`, which translates agents' model IDs into the gateway's IDs, can't contain a colon in this format. Google Application Default Credentials are what the `vertex` provider uses to authenticate.